**Decision guide: resuming a sourcing event in Claude for Manufacturing**

The supplier-quote-request skill of the Claude for Manufacturing plugin has to pick up a request for supplier bids across separate chats. What it tells Claude to do depends on which record is available.

**Is there a stored block?** The `## Sourcing events` block on the Open work page holds the history, even for a new chat with no project: who was asked, the send dates the buyer reported, responses, chases and the decision.

**Does the entry need updating?** It is written without a gate. The block is the buyer's working record, not plant configuration, so `onboarding`'s two-turn approval does not apply. The event's single `###` entry is swapped in place, leaving every other block and file on the page untouched:

```
put --block "Sourcing events" --entry <event id>
```

**Has the buyer added a supplier since approving the drafts?** The earlier yes does not stretch to cover it, since approval holds only for the drafts and suppliers that were shown. The newcomer's own draft is shown first, and only afterwards is anything recorded about it.

**Can the page not be written this session?** One line says so: "Not saved: your Open work page couldn't be written ([reason]). Paste this table back next time and I'll pick up from it." The reply must not say that the event is being tracked.

**Is there neither a stored block nor a pasted table?** Claude is to ask which suppliers were sent what and when. A send history is never reconstructed.

In all of these cases the tracking table is printed in the run's output, whether it was saved or not.